**We're a C# shop. How is Anthropic's SDK distributed for us, and what should I search for to find the Managed Agents types?**

The Anthropic C# SDK comes as a NuGet package. Its beta Managed Agents types are named `BetaManagedAgents*`, so `BetaManagedAgents` is the prefix to search for. The repository on GitHub is `anthropics/anthropic-sdk-csharp`, and it is the place to read the classes and method signatures. Like the other Anthropic SDKs, the C# one includes beta Managed Agents support for `/v1/agents`, `/v1/sessions`, `/v1/environments` and related resources. The `BetaManagedAgents` prefix also appears in the Java, Go, PHP and Rust SDKs, which helps if your team works across languages.